One stray draft in a Claude project needs to go, and Wen, a systems administrator at a publishing house, does not want to write a whole program for a single file. A terminal command would be enough.

The Claude API's Compliance API offers the Delete project document endpoint, which curl can call directly. Wen sets two shell variables: `DOCUMENT_ID` holds the document's tagged ID (a value such as `claude_proj_doc_abc123`), and `ANTHROPIC_COMPLIANCE_API_KEY` holds the compliance API key. Then she runs:

```bash
curl https://api.anthropic.com/v1/compliance/apps/projects/documents/$DOCUMENT_ID \
    -X DELETE \
    -H 'anthropic-version: 2026-10-21' \
    -H "Authorization: Bearer $ANTHROPIC_COMPLIANCE_API_KEY"
```

The `-X DELETE` flag sets the HTTP method, and the two `-H` flags supply the version header and the bearer token. This command hard-deletes the project document permanently, so Wen echoes `$DOCUMENT_ID` first to confirm its value.